Whether a developer must opt in to the beta manually when scheduling Claude Managed Agents runs depends on how the API is called. SDK methods under `client.beta.deployments.*` and `client.beta.deployment_runs.*` attach the required beta header on their own. A curl command or other hand-built request has to include it in `anthropic-beta`, and the value that scheduled deployments need there is `managed-agents-2026-04-01`.